A veterinary clinic's front-desk chatbot has three functions: book a visit, request a callback, and log a question for the vet. The owner wants each pet owner's message to end up in one of them, never as a plain chat reply.

On the Claude Messages API, forced tool use does this: it makes Claude call a tool even when a direct answer was possible. The `tool_choice` parameter offers two forcing types. Type `any` requires a call and lets Claude choose the tool, which suits the clinic's three functions. Type `tool` requires the one tool that the developer names.

```json
{"type": "any"}
```

Model choice matters. Claude Opus 5 accepts both types. A 400 error comes back for both on Claude Fable 5.2 and 5.1, Claude Mythos 5.2 and 5.1, Claude Opus 5.6 and 5.5, and Claude Sonnet 5.6 and 5.5.